**Recognizing a `tnl_` identifier**

The prefix `tnl_` marks the identifier of an MCP (Model Context Protocol) tunnel in the Claude API. Each tunnel has its own unique value of this form, so the string singles out one tunnel. It is found in the `id` field of the `BetaTunnel` object that the Tunnels API returns from `POST /v1/tunnels`. That API is a research preview: it needs `anthropic-beta: mcp-tunnels-2026-06-22` and can change with no deprecation period.